Signing in to an Enterprise Admin Console organization doesn't lift the blocks in a computer's Claude Code managed settings; both sets take effect at once. That covers denied models (`deniedModels`), MCP restrictions (`deniedMcpServers`, `disabledMcpjsonServers`), sandbox denials (`sandbox.network.deniedDomains`, `sandbox.filesystem.denyRead`, `sandbox.filesystem.denyWrite`), blocked marketplaces, and the deny rules of Auto mode. Permission rules combine this way as well: `permissions.deny`, `permissions.ask`, and, from version 2.1.337 on, `permissions.allow`.